Consider a custom tool that creates a ticket and is halfway through when the Python process crashes. On restart, a Claude Managed Agents client built on the reference custom tool loop executes the tool once more, because any tool that was running at the moment the process died is run again. A tool that would then create a duplicate ticket needs rewriting so that repeating it is safe.